Google Cloud Storage, with its default encryption of stored data at rest, is where a report ends up after traveling over a TLS-encrypted connection. A GitHub issue in the public repository may be opened too, but that step is optional. This is the route for the conversation history and code that Claude Code's `/feedback` command sends to Anthropic.